To have `claude-sonnet-5-5` do an agent's everyday work while `claude-opus-5-5` weighs in on hard decisions, both models are named when the Claude Managed Agents agent is created. Sonnet goes in `model`, and Opus goes in a `coordinator` roster under `multiagent`. Managed Agents needs its beta header, and the roster shape needs the Python SDK at `anthropic>=0.121.0`.

```python
import anthropic

client = anthropic.Anthropic()
SYSTEM = """You are a backend engineer designing HTTP APIs.
Consult the advisor tool before decisions that are expensive to reverse."""

agent = client.beta.agents.create(
    name="api_designer",
    model={"id": "claude-sonnet-5-5"},
    system=SYSTEM,
    tools=[{"type": "agent_toolset_20260401"}],
    multiagent={
        "type": "coordinator",
        "agents": [{"type": "advisor", "model": "claude-opus-5-5"}],
    },
    betas=["managed-agents-2026-04-01"],
)
```

The Opus item in `agents` is the advisor entry.